No answer text came back on the first test of a brewery's batch tracking assistant. The developer had let `claude-opus-5-6` script calls to a fermentation readings tool and assumed the whole script would finish within one response.

This is normal for programmatic tool calling, where Claude calls a developer's tools from code in a code execution container (tool version `code_execution_20260120` or later). The tool still belongs to the application, so the script has to wait for it. The Claude API response stops and carries three things:

- `stop_reason: "tool_use"`
- a `container` ID
- a `tool_use` block for the requested tool, whose `caller` field identifies the code execution run that made the call

The brewery's client should run the readings lookup and return the tool result. Until it does, Claude's code cannot complete.